# `ANTHROPIC_BASE_URL` gateways, the Claude apps gateway, and the one-hour cache

`ANTHROPIC_BASE_URL` points Claude Code at an LLM gateway. For the one-hour prompt cache time to live (TTL) to work through such a gateway, configure it to pass the `anthropic-beta` header along unchanged, since part of the one-hour request is carried in that header. The Claude apps gateway works differently: there, your administrator requests the one-hour TTL in a gateway policy, so ask them to do it.